**Our shared HTTP helper sends `Authorization: Bearer` everywhere. Which credential header goes on the work-queue routes of a self-hosted Claude Managed Agents environment, and what do those routes do?**

Send the API key in `x-api-key`. Claude Managed Agents (beta) has two environment endpoints for self-hosted work, and both authenticate with that header.

WorkQueueStats reports on the self-hosted work queue: its depth, the pending work and the workers.

```
GET /v1/environments/{environment_id}/work/stats
x-api-key: <key>
anthropic-version: 2026-10-21
anthropic-beta: managed-agents-2026-04-01
```

StopWork, at `POST /v1/environments/{environment_id}/work/{work_id}/stop`, stops a work item that has been claimed. It takes both the environment ID and the work ID in the path, and it uses the same headers. The Python and TypeScript SDK methods are `client.beta.environments.work.stats` and `client.beta.environments.work.stop`.